No Claude model offers vaults outside of beta. Whether an agent uses `claude-opus-5-5` or `claude-haiku-4-5-20251001`, the Claude Managed Agents feature that stores an end user's third-party credentials has the same beta status, and a request that touches it has to opt in. The opt-in takes the form of one required beta header, whose value is:

```
managed-agents-2026-04-01
```